# Five setup mistakes when calling a self-hosted Claude Managed Agents server

Since a self-hosted Claude Managed Agents server shares its API with Anthropic's hosted Managed Agents service, the official SDK, cURL and the `ant` CLI need only a different base URL and a different key. Each mistake below concerns one of those two settings.

**1. Using a Claude API key.** The server expects its own server API key. Put that value in `ANTHROPIC_API_KEY`, and put the server's address in `ANTHROPIC_BASE_URL`.

**2. Exporting from the wrong directory.** On the quickstart stack, the key is read out of the `.env` file with a relative path, so the commands belong in the directory that contains the file:

```bash
export ANTHROPIC_BASE_URL=http://127.0.0.1:8400
export ANTHROPIC_API_KEY=$(grep '^CMA_SERVER__API_KEY=' .env | cut -d= -f2)
```

**3. Sharing the terminal with other tools.** After the exports, all `ant` commands in that terminal target your server, which is the intent. Claude Code and `docker compose` consult those variables too, so run them in a different terminal and reserve this one for the server.

**4. Stopping the port-forward.** A Kubernetes deployment uses the same pair of variables, and its port-forward has to stay up while you make calls.

**5. Leaving the hosted address in a raw request.** The SDK and the CLI pick up the address from the environment. A raw HTTP request, such as a copied cURL command that creates an agent, names its host in the URL. Change `https://api.anthropic.com` to `$ANTHROPIC_BASE_URL` before you send it.

After setup, a listing command in the reserved terminal queries your server for its agents:

```bash
ant beta:agents list
```